A platform engineer at a regional bank has spent months connecting internal systems to AI applications through the Model Context Protocol (MCP), and she suspects engineers at other banks are hitting the same walls. She wants a place to compare notes with them.

That place is the Financial Services Interest Group (FSIG), an Interest Group in the MCP community. It brings together participants from regulated financial institutions for three purposes: identifying MCP adoption and interoperability problems that they share, exchanging implementation experience, and connecting those needs to existing protocol capabilities and community work. She can describe the obstacles her team met, hear how other institutions handled them, and learn which MCP capabilities or community efforts already address them. To take part, she joins the `#financial-services-ig` channel on the MCP Contributors Discord; calls are open, and no approval is required to attend or contribute.